`design_project_version_restored` is an activity type in the Compliance API feed (`GET /v1/compliance/activities`). It records that a Claude Design project's working tree was rolled back to a previously saved version, an action that replaces the project's current files with the files of that version. `design_project_id` identifies the project that was restored. An excerpt with other fields omitted:

```json
{
  "type": "design_project_version_restored",
  "design_project_id": "design_proj_01HX..."
}
```